Staff at an airline enter their password, pass through a second page on a different company hostname, and then find that Claude has refused the return from the browser. Owen, the endpoint engineer, suspects the extra page.

Claude Desktop on 3P accepts the authorization URL's host as the referrer of the sign-in callback. When the app rejects a callback because of its referrer, the app log names the rejected host, so Owen starts there.

He adds that hostname to `additionalRedirectReferrerHosts` in the `inferenceGatewayOidc` object, which configures the identity provider for gateway sign-in. The attribute is a string of space-separated hostnames that are also accepted as the referrer:

```json
{
  "clientId": "<client-id>",
  "issuer": "https://idp.example.com",
  "additionalRedirectReferrerHosts": "mfa.example.com sso.example.com"
}
```